**Q: I use Microsoft Clarity and noticed something with that name in the Claude marketplace. Is it just a way to look up Clarity's documentation?**

Documentation is only one of three things it covers. The Microsoft Clarity plugin in the Claude marketplace is described as an "MCP Server for Microsoft Clarity." Its listing says the extension enables integration between AI systems and Microsoft Clarity, and it names three kinds of content that become accessible: project analytics, documentation, and session recordings. So, according to the listing, the plugin reaches a project's analytics and the session recordings as well as the documentation. The marketplace page for the plugin has an "Add to Claude" link.